**Briefing: pre-built skills in five official Claude Code plugins**

The skills reference of claude-automation-recommender, a skill in the claude-code-setup plugin in anthropics/claude-plugins-official, lists ready-made skills from five official plugins. A skill, in Claude Code, is packaged expertise with workflows, reference materials and best practices.

**plugin-dev** has the longest list, with six skills for plugin development:

| Skill | Best for |
|---|---|
| skill-development | Creating new skills with proper structure |
| hook-development | Building hooks for automation |
| command-development | Creating slash commands |
| agent-development | Building specialized subagents |
| mcp-integration | Integrating MCP servers into plugins |
| plugin-structure | Understanding plugin architecture |

**commit-commands** covers Git workflows with two skills. The commit skill creates git commits with proper messages, and commit-push-pr handles the full workflow of committing, pushing and opening a pull request.

**frontend-design** supplies a skill of the same name for creating polished UI components. Its value, as the claude-automation-recommender reference puts it, is that it "Creates distinctive, high-quality UI instead of generic AI aesthetics."

**hookify**, listed under automation rules, offers writing-rules, a skill for creating hookify rules for automation.

**feature-dev** also shares its name with its skill, feature-dev, which is an end-to-end feature development workflow.

Together the five plugins account for eleven listed skills: six from plugin-dev, two from commit-commands and one each from frontend-design, hookify and feature-dev.